**Keeping unpermitted users away from an MCP server's endpoints**

A developer whose remote server exposes user data or administrative actions over HTTP needs a way to admit permitted users and turn away everyone else. No single identity vendor is required for this: any authorization or identity system can be used as long as it satisfies the protocol's requirements, which follow OAuth 2.1. The Model Context Protocol (MCP, version 2026-07-28) calls this mechanism MCP authorization.